"Why should volunteers be held to a clock?" Dmitri maintains a Model Context Protocol (MCP) SDK in his evenings, and he bristles at deadlines like triaging issues within two business days or adding new protocol features within six months.

Those deadlines come from SEP-1730, the MCP SDK tiering proposal created on 2025-10-29: the two-day triage is a Tier 1 requirement, and the six-month window applies to Tier 2. The proposal acknowledged that the community had raised concerns about rigid timelines and kept the time-based commitments anyway, for three reasons. They give users clear expectations, they give maintainers measurable goals, and they allow flexibility through tier progression.

For Dmitri, the flexibility lies in which tier he aims for. Tier 3 carries no timeline commitments for updates, and he can apply to advance later. The proposal is Final and historical, so the current specification governs.